To find out whether Claude's preferred experiment depends on a mistaken assumption, a scientist needs a ranking with listed, editable assumptions. The request for one reads: "Build me a prioritization model for my five experiments that I can edit. List the assumptions you are making. Let me change any assumption to see how the ranking changes." Correcting an assumption that does not fit shows whether another experiment moves into first place. The technique is an exercise in Claude Academy's beta course AI Fluency for Scientists.